Anthropic's algorithmic-art skill (anthropics/skills repository) suggests techniques for Claude to consider according to the theme of the algorithmic philosophy, the manifesto behind a generative piece. For a philosophy about organic emergence, it offers elements that accumulate or grow over time, random processes constrained by natural rules, and feedback loops and interactions. For one about mathematical beauty, it offers geometric relationships and ratios, trigonometric functions and harmonics, and precise calculations that create unexpected patterns.